`EnvironmentWorker`, imported from `anthropic.lib.environments` in the Python SDK, serves a self-hosted Claude Managed Agents environment (beta) and can expose custom tools. The client authenticates with the environment key as `auth_token`, the custom async function carries `@beta_async_tool`, and `beta_bash_tool` comes from `anthropic.lib.tools.agent_toolset`. `worker.run()` executes as an asyncio task that `SIGINT` or `SIGTERM` cancels.

```python
import asyncio
import contextlib
import os
import signal
from anthropic import AsyncAnthropic, beta_async_tool
from anthropic.lib.environments import EnvironmentWorker
from anthropic.lib.tools.agent_toolset import beta_bash_tool


@beta_async_tool
async def get_order_status(order_id: str) -> str:
    """Look up an order in the internal fulfillment system by order ID."""
    return f"Order {order_id}: shipped"


async def main() -> None:
    environment_key = os.environ["ANTHROPIC_ENVIRONMENT_KEY"]
    environment_id = os.environ["ANTHROPIC_ENVIRONMENT_ID"]
    async with AsyncAnthropic(auth_token=environment_key) as client:
        worker = EnvironmentWorker(
            client,
            environment_id=environment_id,
            environment_key=environment_key,
            tools=lambda env: [beta_bash_tool(env), get_order_status],
        )
        task = asyncio.create_task(worker.run())
        loop = asyncio.get_running_loop()
        for signum in (signal.SIGINT, signal.SIGTERM):
            loop.add_signal_handler(signum, task.cancel)
        with contextlib.suppress(asyncio.CancelledError):
            await task


asyncio.run(main())
```